Someone whose presentation already exists as a PowerPoint file has an alternative to Claude Slides, the feature that creates an editable deck next to a Claude conversation. For a deck in that format, the work can stay in PowerPoint, because Claude is able to work inside that application. The guide to read for this case is "Building a PowerPoint with Claude".